**Q: I run quality and maintenance at our plant, and our ops lead asked me to gather files for the Claude for Manufacturing setup. What should I pull from my side?**

Two groups in the intake list of the plugin's `onboarding` skill are yours. The production and maintenance group asks for an MES or production export (jobs, work orders, cycle times, downtime), maintenance history or a work-order dump from your CMMS, an asset or equipment register (machines, work centers, cells), and a historian or sensor export if you have one. The quality group asks for a recent NCR (nonconformance), a recent 8D or corrective action report, inspection records or FAI reports, and your quality manual or your ISO / AS9100 / IATF certificate. Maintenance history is skipped when a CMMS connector is live.